A developer at an online university builds an admin timeline of Claude usage events. He appends each record to the bottom of the page as it arrives, and the result reads backwards. He also wonders whether two events with an identical timestamp have any defined order.

His data comes from the Compliance API's Activity Feed, the log of organization events such as authentication, chat creation, and file uploads. The feed returns activities newest first. When two activities share the same `created_at` value, the tie is broken by activity ID.

A latest-on-top view can display records in the order received. For an oldest-first timeline, he reverses that order. If he stores the events and sorts them later, `created_at` alone leaves ties unresolved, so he should keep each activity's ID and use it as the second sort key.